# Design note: Claude Desktop on 3P on Azure AI Foundry

**Context.** The team runs one Foundry deployment named `team-sonnet`. Devices cannot reach the provider's model-list endpoint. The Entra ID app registration already has **Allow public client flows** enabled.

**Sign-in.** The key `inferenceFoundryAuthFlow` (since version 1.19367.0) selects how Entra ID sign-in runs, with the values `device-code`, `browser` for the system browser, and `broker` for the OS identity broker. We leave it at the default, `device-code`. Users see a code to enter at microsoft.com/devicelogin, and the public client flows requirement is already met.

**Discovery.** `modelDiscoveryEnabled` (since version 1.8089.0) fills the model picker from the provider at launch and is on when unset. We turn it off because the endpoint is unreachable. Two consequences follow: `inferenceModels` is now required, and it must hold full model IDs, since tier aliases such as `sonnet` depend on discovery.

**Model list.** On Foundry, the exact model ID is the deployment name. The IDs used elsewhere do not apply here, such as the Vertex publisher ID `claude-sonnet-5`, the Bedrock inference-profile ID `us.anthropic.claude-sonnet-5`, or an ID from a gateway's `/v1/models` endpoint.

```json
[
  {"name": "team-sonnet",
   "labelOverride": "Team Sonnet",
   "maxEffort": "high"}
]
```

`labelOverride` gives the picker a fixed display name instead of one auto-formatted from the ID. `maxEffort` sets the highest effort level on offer, so Claude Desktop hides anything above `high` and never requests it. Valid levels are `low`, `medium`, `high`, `xhigh` and `max`, and an unrecognized value means low, so reviewers should check the spelling.